**Awkward case: my Claude Code task needs stuff that's only on my laptop, but I have to shut the laptop for a trip. Remote Control or cloud session?**

Neither fits yet. Remote Control runs on your machine and needs it on, while a cloud session runs in a cloud VM and can't reach what's only on your laptop. The fix depends on what the task needs. Code or configuration can be pushed to the repo, and then a cloud session works. A database on your laptop or an interactive sign-in means finding a way to leave the computer on.

If the work is already under way in a terminal and the computer has to close, push what's done, start a new cloud session, and describe what's left.